**How to get a Claude agent to verify its work**

A developer who wants Claude to look at the outcome of its actions, a practice called environment inspection, can ask for it in plain instructions. The instructions name what to check and, where relevant, which tool to use. One example for an agent that makes videos is pulling screenshots from the video with FFmpeg to confirm visual quality. The place to put such guidance is the agent's system prompt, which can direct Claude to carry out these inspections.